A product director at a consumer electronics company sees her teams shipping sooner and complaining less about drudgery since adopting AI. None of it appears in the savings report, and she wants to know whether it should count.

Anthropic's Enterprise AI Transformation Guide says it should. In Step 3, "Scale impact," the guide describes a return-on-investment (ROI) framework that goes beyond simple cost savings. Financial impact matters, it says, but strategic benefits are "equally important."

It gives three examples: faster time-to-market for new products, improved decision quality from better data analysis, and enhanced employee satisfaction from eliminating tedious work.

Her observations fit the first and third. Under the guide's approach, she would ask for the report to carry these strategic benefits next to hard savings and productivity gains, with the same weight.